**Can I get readable progress notes from Claude Sonnet 5.5 without sending a beta header?**

*We'd like to show users what the agent is up to between tool calls, and I assumed that always needs the `thinking-display-updates-2026-08-18` beta.*

That beta is required for `display: "updates"`, but Claude Sonnet 5.5 has another route. Set the thinking type to `type: "between_tools"`, which needs no beta. Every `thinking` block with text in the response is then a progress update, the short note Claude writes before calling a tool.

One thing changes compared with `display: "updates"`: under `"between_tools"`, the Claude API response contains no reasoning blocks at all. An update block can still be empty, so show nothing for those.